`allowedMcpConfigFlagServers` is a managed Claude Code setting that lets an app such as Xcode start Claude Code while `disableSideloadFlags` stays on. With `disableSideloadFlags` on, Claude Code exits when the app hands over its MCP servers through the `--mcp-config` flag. Listing those servers' names in `allowedMcpConfigFlagServers` allows them. The key requires Claude Code v2.1.359 or later, and that includes the separate copy of Claude Code that Xcode runs.